**The `hooks` option of `ClaudeAgentOptions` (Python Agent SDK)**

`hooks` is the `ClaudeAgentOptions` field where hook callbacks are registered in the Python Agent SDK. Its value is a dict: each key is an event name such as `"PreToolUse"` or `"PostToolUse"`, and each value is a list of `HookMatcher` objects holding the callbacks. The finished options object goes to `query()`. In this example, `validate_bash_command` and `log_tool_use` are async hook callbacks that you define.

```python
options = ClaudeAgentOptions(
    hooks={
        "PreToolUse": [
            HookMatcher(matcher="Bash", hooks=[validate_bash_command], timeout=120),
            HookMatcher(hooks=[log_tool_use]),
        ],
        "PostToolUse": [HookMatcher(hooks=[log_tool_use])],
    }
)

async for message in query(prompt="Analyze this codebase", options=options):
    print(message)
```